Proposing an incident and declaring one are separate acts in the fictional webshop on-call setup, and Claude is allowed only the first. It can suggest that a problem merits an incident; a person has to make the declaration by opening a thread in the format matching STACK.md's `incidents` binding, which here means starting it with `🔴 INC:`. Until that happens, no incident exists. The rule appears under "Incident records" in the example ONCALL.md of Anthropic's oncall-kit.